Two developers can both run Claude Code and still have different features within reach, because feature access follows from how each of them authenticates. There are seven provider options: Microsoft Foundry, Amazon Bedrock, Claude Platform on AWS, the Anthropic-managed and the Google-managed Google Cloud offerings, the Anthropic Console, and a Claude subscription. Whichever of these a developer authenticates through, the Claude Code CLI runs on it.